**Worked example: a clean result from a support bot**

A developer runs a support bot on Claude Fable 5.1 at default effort and wants to know whether the harness breaks preserved thinking, the Claude API check that matches each replayed `thinking` block's signature against the conversation sent with it. She captures some production conversations, mostly brief questions and answers, and replays them in `drop_block` mode with `drop_block_probe.py`. No blocks are dropped.

The probe, however, warns that several conversations have a maximum replayed-thinking count of zero. She works through the possible explanations. First requests never replay anything, but these conversations run to several turns, so that accounts for only part of it. A harness that strips thinking before sending would also leave nothing to check; she reads her code and finds it keeps the blocks. The remaining cause is adaptive thinking: the captured assistant turns hold almost no thinking blocks, which fits how Claude Fable 5.1 often treats short turns at default effort.

Her report therefore states that the bot's traffic carries little thinking and is lightly exposed to the check. She does not call it a pass, because a zero counts only when most turns in the slice replay thinking.

To test the harness properly she makes a second capture through the same code, using tasks that need reasoning and altering nothing else. Before paying for a replay she confirms the thinking count:

```text
python3 shared/preserved-thinking-migration/drop_block_probe.py captures/ --dry-run
```